# Troubleshooting Claude Code cloud sessions: auto-fix, `/big-bets`, and deletion

A cloud session is a Claude Code session that runs on cloud infrastructure and appears at claude.ai/code. Auto-fix has Claude watch a pull request and respond to CI failures and review comments.

**Symptom: the Auto-fix toggle is unavailable.**
One known cause is PR Steward. In a repository where it works on your pull requests, the toggle is unavailable. Asking in words is no workaround for a PR that PR Steward is watching, because that request fails.

**Symptom: the PR has a merge conflict and auto-fix did nothing.**
This is expected. When the base branch advances and creates a conflict, GitHub sends no webhook, so Claude gets no event to act on. Open the session and ask Claude to rebase.

**Symptom: `Ask your admin to turn on /big-bets` appears on a Team plan.**
The `/big-bets` command, which ranks large jobs by their worth and is in public beta on some plans, has to be enabled by an Owner. The **Big bets** toggle is at **Organization settings > Claude Code** (https://claude.ai/admin-settings/claude-code).

**Symptom: you can't find the Delete option.**
It lives in **⋯** menus in three places: on a session you hover over in the sidebar, next to the title of a session you have open, and on a session you hover over in the archived sessions list.

**Symptom: a deleted session is gone from claude.ai/code.**
Deletion is permanent and cannot be reversed. A confirmation prompt appears before a session is deleted, so that is the point at which to back out.